The `updated_at` field on a Claude API user profile, the record for one end customer, can stay unchanged when Anthropic opens or ends a restriction or ban. Changes to `enforcement_status` and `enforcement_actions` don't reliably update it. To detect enforcement changes, list your user profiles at regular intervals and compare those two fields against the values from your previous check. Anthropic sends no webhook events for these changes.